An engineer opened a protocol proposal about letting clients search a server's tools instead of loading them all. One morning he finds it closed, with no vote that he can see, and he suspects someone overstepped.

Under the charter of the Model Context Protocol (MCP) Progressive Disclosure Working Group, this can be a legitimate action. Proposals to change the protocol travel through the SEP process, and the WG Leads of this group may triage and close SEPs on their own authority when those SEPs fall within the group's scope, which is the organization of MCP primitives such as tools, resources, prompts and tasks. No consensus round is needed for that step. There is one condition: the leads must document their rationale. The engineer should look for that written reasoning, and if none exists, ask the leads to provide it.